CMEK (customer-managed encryption keys) lets Anthropic encrypt certain data at rest with a key the customer holds, and setting it up takes a particular role that varies by product:

* Claude Platform requires Organization Admin.
* Claude Platform on AWS requires Admin.
* Claude Models on Google Cloud (Anthropic managed) requires Claude Admin (`roles/claude.admin`).
* Claude Enterprise requires Owner or Primary Owner.